A per-run `agents.create()` call is a recognized anti-pattern in Claude Managed Agents. It appears at the top of a script that executes repeatedly, or inside a function triggered per request or per cron tick. There are three costs: orphaned agent objects accumulate, each invocation pays create latency, and the versioning model is defeated. The correction is to hoist the call into setup that runs once, persist the agent ID, and let the repeated code call only `sessions.create()` with that ID.